After an e-commerce company moved Claude Code behind its LLM gateway, the relay to the model provider, ordinary prompts worked but fast mode stopped being available. Yusuf, the administrator, has rechecked `ANTHROPIC_BASE_URL` and found nothing wrong.

Fast mode's availability check doesn't follow `ANTHROPIC_BASE_URL`. It calls `api.anthropic.com` directly, and it can fail, be intercepted, or be skipped for lack of an Anthropic credential. `CLAUDE_CODE_SKIP_FAST_MODE_NETWORK_ERRORS` or `CLAUDE_CODE_SKIP_FAST_MODE_ORG_CHECK` restores fast mode in those cases, and which of the two fits depends on the configuration.

Yusuf should include one when the organization uses fast mode and any of these holds:

* Developers authenticate with `ANTHROPIC_AUTH_TOKEN` alone.
* Developers use a gateway-issued key in `ANTHROPIC_API_KEY` or from an `apiKeyHelper`.
* The network blocks or intercepts direct requests to `api.anthropic.com`.